**I set `disableDesktopLocalSessions` through device management and figured that covers everyone, including machines on our bootstrap server. Does it?**

No. The place for this key, which turns off local Code sessions in Claude Desktop when `true`, follows how each device gets its configuration:

* **Device management:** set it alongside your other Claude Desktop settings.
* **Bootstrap server or Enterprise Admin Console:** set it in the server's response or in the console. That configuration replaces the device-management value, even where it leaves the key out.
* **Applied locally by users:** add Claude Code's key of the same name to Claude Code's managed settings. New settings there can replace Claude Desktop's policy, including the sandbox.

Your bootstrap machines need the key in the server's response.